Suppose a worker that calls Claude Managed Agents starts receiving 429 responses and has to decide how long to keep trying. If the organization has reached its monthly spend cap, every attempt fails until access resumes, so the safe design bounds the retries after any 429. The worker has no error code to consult, because Managed Agents is one of the APIs that do not add the spend-cap code. The sole difference from a rate-limit 429 lies in the error's `message`, which is not meant to be matched in code.